Prompt caching in the Claude API lets a breakpoint be set at a tool definition in the `tools` array. The chosen tool may be a server tool like web search, a tool the developer defined, or the wait tool (`wait_20261101`). It must not be a deferred tool, one with `defer_loading: true`, because those two settings can't share a definition. The marker is the `cache_control` property, shown here on a computer use toolset entry:

```json
{
  "type": "computer_toolset_20260801",
  "cache_control": { "type": "ephemeral" }
}
```